**Q: Quick sanity check before I build this. I'd like my weekly agent on self-hosted Claude Managed Agents to use a skill that my teammate owns. If I lack permission, creation will just fail and I'll know, won't it?**

Creation won't warn you. A scheduled deployment (an agent that runs at set times) created with your personal sign-in acts as you, with the default access of the `user` role. When its runs need another person's subagent, skill, or memory store, the server saves the scheduled deployment and then refuses every run.

A successful save therefore says nothing about whether runs will start. Before creating the deployment under your sign-in, check who owns each subagent, skill, and memory store it relies on, and confirm afterward that runs start.